**What do I get back when I register an OTel destination with the Claude API?**

A successful call to the Claude API endpoint `POST /v1/organizations/telemetry_destinations` returns a `TelemetryDestination` object, which describes the OpenTelemetry destination you registered. Its `type` is always `"telemetry_destination"`, and its `id` is a unique identifier of the form `tdst_...`.

The object also contains `created_at`, `updated_at`, `delivery_health`, `display_name`, `endpoint_url`, `header_names`, `state`, `traces` and `workspaces`. The `display_name` is null when you didn't set one, as with this request:

```bash
curl https://api.anthropic.com/v1/organizations/telemetry_destinations \
    -H 'Content-Type: application/json' \
    -H 'anthropic-version: 2026-10-21' \
    -H "Authorization: Bearer $ANTHROPIC_API_KEY" \
    -d '{
          "endpoint_url": "https://gateway.example.com",
          "workspaces": {
            "type": "all"
          }
        }'
```